# Metric definitions for a monthly plugin operations report

This report for a Claude Enterprise organization counts events from the Compliance API Activity Feed, which records Plugins API writes and related actions in claude.ai. Each metric states what it counts and how to read it.

**New plugins published.** Count `claude_plugin_created`. It includes uploads through the Plugins API, uploads in claude.ai, and accepted requests to publish, and it leaves out plugins created by a Git synchronization. Keep `marketplace_created` out of this number, since it marks the first upload creating the library marketplace.

**Versions stored.** Count `claude_plugin_version_created`, which is emitted whenever a version is stored.

**Updates to existing plugins.** Count `claude_plugin_updated`, emitted when a new version is uploaded to a plugin that already exists.

**Served-version changes.** Count `claude_plugin_served_version_updated`, which tracks changes to the version that members receive.

**Marketplace activity.** Count `marketplace_updated`, but do not label it "default changes". It is emitted when the default installation setting changes and also when an administrator or owner starts a synchronization in claude.ai. One default change counts once, with no per-plugin events, although the organization-wide value changes for every plugin that inherits the default.

**Member archive downloads.** Count `claude_plugin_archive_accessed` and present it as a lower bound, because a record of the download is not guaranteed. This is the only Plugins API read on the feed, so the report cannot count list or lookup calls.

**Display names.** Plugin, version, and marketplace IDs in events match those that the Plugins API returns, so they can be looked up directly. Provide an "unlisted" row for marketplaces that the API does not list, such as one holding plugins that Anthropic publishes.